When a data engineer needs to repeat a lab instrument file conversion dependably inside a production pipeline, exportable parser code is what makes it reproducible. Claude can supply such a parser in Python alongside the standardized output, which is either Allotrope Simple Model (ASM) JSON or a flattened 2D CSV. This capability comes from the skill named `instrument-data-to-allotrope`, or Instrument Data to Allotrope.